The Artifact tool in Claude Code refuses calls once settings turn Artifacts off, and since version 2.1.327 that includes sessions that are already running. The same release narrowed the Artifact publish prompt. It stopped offering "don't ask again" in subagents, and also after a background task result, after someone else's message, or after a compaction.